**Why `chatTabEnabled` may have no effect**

An admin of Claude Desktop on third-party (3P) who changes `chatTabEnabled`, `chatAdvancedFileAnalysisEnabled` or `coworkTabEnabled` may see nothing happen. The app disregards those keys in two situations. In the default one, chats and tasks are merged into a single experience. In the other, `desktopHome` is `off` and the Claude tab is absent for users. These are the on and off states of Unified Claude, the feature that decides whether users get Chat.